Devin, a sales analyst, uses the Claude account that his employer provides. One afternoon he nearly pastes in a draft of his résumé, then pauses and wonders whether anyone at the company could ever see the chats he has there.

The company may. His employer's account is Claude for Work, which means the Team or Enterprise plan, and under Anthropic's Commercial Terms of Service the customer organization is the "Controller" of the data submitted by its Users. As Controller, the customer may access and export that data, and conversation history is one example of it. Devin is one of those Users, so his conversations in the work account are data that his employer may access and export. To learn what his company allows in the account, he should ask its administrators about their Claude usage policies.